Gwen owns a garden supply store and is impatient. She would like Claude to start rewriting listings straight away, beginning with the first one on the list.

The catalog refresh in Anthropic's `seo-ai-visibility` skill, from the Small Business plugin, tells Claude to do something else first: run the scoring pass across the whole catalog before writing anything. The reason given is that the owner needs to see the size of the problem. The skill's sample scan shows the format:

```
Catalog scan — 412 products

Missing SEO description        318   77%
Missing or duplicate alt text  287   70%
Description under 40 words     201   49%
Duplicate description text      94   23%  (11 clusters)
Title is a bare SKU             38    9%

Fully complete                  41   10%
```

Those figures are illustrative. Gwen would see counts for her own catalog before any rewriting begins.